`API returned an empty or malformed response (HTTP 200)` is the error Claude Code shows when the reply it received wasn't an API response. Behind an LLM gateway, the proxy an organization runs between Claude Code and the model provider, the reply came from the gateway or from an intermediate proxy, and it is often an HTML error page or login page. Test the gateway with a curl request, then fix the route that answers with something other than a Claude API response.